**Generating and adapting SAP Fiori elements applications with an AI coding assistant**

A developer who wants an AI coding assistant to generate an SAP Fiori elements application, or to adapt one, can find a connector for that purpose in the Claude marketplace. Generation and adaptation are the two jobs that its marketplace entry describes, and SAP Fiori elements applications are the stated target of both. The connector is called the SAP Fiori MCP Server, and its page on claude.com offers an "Add to Claude" option.